**The `anthropic-workspace-id` header on Claude Platform on AWS**

`anthropic-workspace-id` is a header that the Claude Platform on AWS example request sends when it calls List Workspace Rate Limits, the Claude API's beta endpoint for reading a workspace's rate limits. Its value comes from `$ANTHROPIC_AWS_WORKSPACE_ID`:

```bash
-H "anthropic-workspace-id: $ANTHROPIC_AWS_WORKSPACE_ID"
```

The header is an addition to the `$WORKSPACE_ID` path parameter in `/v1/organizations/workspaces/$WORKSPACE_ID/rate_limits`, and the example includes both. The corresponding examples for `api.anthropic.com` and Google Cloud (Anthropic managed) do not include this header.